**My Python code grabs the first content block as the answer. Will that survive adding an MCP server mid-conversation?**

No. With this Claude Messages API beta (`inline-tools-2026-09-15` plus one `mcp-client` header), the response opens with `mcp_tool_listing` blocks, one for each server whose tool list the API fetched. So `content[0]` is a listing of a server's tools, not the reply text. Loop over the blocks and branch on `type`:

```python
for block in response.content:
    match block.type:
        case "mcp_tool_listing":
            print(block.mcp_server_name, [tool.name for tool in block.tools])
        case "text":
            print(block.text)
```

The first case prints the server's name with its tool names, and the second prints the model's text.